A million tokens does not hold the same amount of text on every Claude model. On older models it covers about 750k words, while on the current tokenizer the figure is closer to 555k words, equivalent to around 2.5M Unicode characters. A developer checking whether a document collection fits a 1M-token context window therefore needs the matching estimate. The dividing line is the tokenizer that arrived with Claude Opus 4.7.